A freelance brand designer is finishing a rebrand for a coffee roaster. The client's shortened web addresses should run on the roaster's own new web name, the old name should be retired, and the small icon that browsers show in the tab has to match the new logo.

Linkly, a link-management and analytics platform, supports custom domains, and the Linkly connector for Claude has four tools for managing them. `list_domains` shows which domains are in place. `create_domain` adds one, which covers the roaster's new name, and `delete_domain` removes one, which covers the old. The tab icon is called a favicon, and `update_domain_favicon` is the tool for changing it. These tools act within the authenticated Linkly workspace that the designer signs in to via OAuth, with no API keys to copy or paste.